A forensic investigator reviewing system logs finds a suspicious change recorded under a developer's name, but the developer says his AI coding assistant made it. Both accounts can be consistent with the logs. According to Anthropic's "The enterprise guide to securing coding agents," dated November 23, 2026, an agent in Claude Code runs by default under the identity of the developer who oversees it. The agent acts inside that developer's session, and most logs outside Claude Code show only the developer's name. This differs from the usual arrangement of named accounts for people and per-workload identity for software. The guide notes that in an incident, an organization may need to distinguish agent actions from developer actions to respond appropriately, so the name in an outside log may not settle who acted.